Fault codes, engine data, utilization and trips are among the details a fleet user may want when checking on a vehicle, a trailer, a driver or a piece of equipment. Claude can retrieve them on request once it has access to the user's Samsara account. That access comes from Samsara MCP, a plugin in the Claude marketplace whose listing includes these lookups among its capabilities.